**Textbook passage: the IDs that link Managed Agents calls in PHP**

Much of the Claude Managed Agents API in the PHP SDK consists of taking an ID from one response and handing it to another call. Two such hand-offs involve files and custom tools.

A file ID comes from an upload. The call lives on `$client->files` and takes an `Anthropic\Core\FileParam`:

```php
$file = $client->files->upload(
    file: FileParam::fromResource(fopen($csvPath, 'r'), contentType: 'text/csv'),
);
```

The value `$file->id` is then used when a session is created. Passing `resources: [BetaManagedAgentsFileResourceParams::with(fileID: $file->id, mountPath: '/data.csv')]` to `$client->beta->sessions->create(...)`, next to `agent: $agent->id`, `environmentID: $environment->id` and `asyncTools: ['type' => 'enabled']`, mounts the file at `/data.csv`. The class belongs to the `Anthropic\Beta\Sessions` namespace, and this form of `::with()` needs PHP SDK 1.0.0 or later.

An event ID comes from the session's record of activity. A client that prefers polling to streaming iterates `$client->beta->sessions->events->list($session->id)->pagingEachItem()` and finds `$event->type` and `$event->id` on every item.

One event type gives that ID a specific job. An `agent.custom_tool_use` event is the agent's call to a custom tool, meaning a tool that your application runs, and the reply names the call by its event ID:

```php
$client->beta->sessions->events->send($session->id, events: [[
    'type' => 'user.custom_tool_result',
    'customToolUseID' => $event->id,
    'content' => [['type' => 'text', 'text' => 'All 42 tests passed.']],
]]);
```

A check precedes this reply. The event's `evaluated_permission` decides whether the tool may run: when it is `ask`, confirmation comes before execution, and when it is `deny`, the application neither executes the tool nor sends a result.